`python -m pytest -p <module>` loads a module of your own first, which is needed when mocking Anthropic Python SDK requests with `respx` or `pytest-httpx`. That module calls `httpx2.alias_httpx()`, which makes `import httpx` resolve to `httpx2`, the library that the SDK uses. Putting the call in `conftest.py` is too late, because both plugins import `httpx` before it runs. The module name below is only an example.

```python
# alias_first.py
import httpx2

httpx2.alias_httpx()
```

```bash
python -m pytest -p alias_first
```